A developer who volunteers his technical skills at a veterans' nonprofit has been asked to write a short note for the staff about a Claude add-on they want to try. He likes to list exactly what any add-on exposes to Claude, so he goes looking for the names of its tools.

The add-on is the Military and Veteran Family Assistant connector, which gives Claude a reviewed list of programs for military and veteran families. Its marketplace listing shows three tools:

```
get_program
search_programs
start_here
```

He can copy those three names into his note as the connector's listed tools: `get_program`, `search_programs` and `start_here`. He can add that the connector only looks things up, is free, needs no sign-in and is currently in pilot, with local resources for the Hampton Roads region of Virginia along with programs that work from anywhere.